`search_tools("I need to check the weather", top_k=3)` is the test of semantic search in the Python Claude Cookbook recipe "Tool search with embeddings" (November 24, 2025). With embeddings from SentenceTransformer's `all-MiniLM-L6-v2`, it returned three weather-related tools, found through the meaning of the sentence and not through an exact tool name.

```
1. get_weather (similarity: 0.560)
2. get_forecast (similarity: 0.508)
3. get_air_quality (similarity: 0.401)
```